**What to check after `Role not found.`**

Suppose a sync job sends a `role_id` to the Claude Compliance API and gets a 404 with the message `Role not found.` That generic text gives no cause, so the job has to look elsewhere. Comparing the ID with what the list endpoint for roles returns verifies whether it is still readable, and recent role activities let the job reconcile its own records. Groups and organizations follow the same procedure: verify against the corresponding list endpoint, then reconcile against the matching activities in the Activity Feed.